Some executives won't open a spreadsheet. Fatima, head of growth at a meal-kit company, reports to a CEO who wants a written document that explains the quarter and ends with a plan.

Claude can create a Word document alongside a dashboard. In Claude Academy's campaign analysis example, Claude produced a detailed Word analysis of 10-15 pages from Q3 campaign data. It opened with an executive summary, continued with a part on what is working (top performers and success patterns), then a part on what is not working (underperformers and root causes), and included strategic recommendations in the form of a Q4 action plan. To get something similar, Fatima uploads her campaign data and asks Claude to create both a dashboard and an analysis report, saying that she needs to know what to do differently next quarter.